**Q: Will the cached document expire before I finish its chunks?**

For Contextual Embeddings, where Claude sees a full document and writes a short situating description for each of its chunks, the Claude Cookbook contextual retrieval guide (September 13, 2024) relies on prompt caching. It gives the lifetime of the cache holding the full document as 5 minutes and calls that plenty of time to process all chunks in a document.

That reasoning rests on ordering. The guide handles all chunks from one document sequentially: the first request writes the document to the cache and the following ones read it back. Keep each document's chunks together in your ingestion job so that they are processed while the cached copy is still available.